To capture raw Zoom meeting data by recording while skipping the step of asking the host, an app fetches a token from `GET /meetings/{meetingId}/jointoken/local_recording`. The OAuth app must first request a scope, either `Meeting_token:read:local_recording` at user level or `Meeting_token:read:admin:local_recording` at admin level. The token then goes to the Meeting SDK in the `app_privilege_token` join parameter. The Windows guide in the Zoom plugin for Claude calls it an OAuth app privilege token and marks the approach as advanced.